The headers `anthropic-version` and `anthropic-beta` play different roles on the Claude API's organization webhook `regenerate_signing_secret` request. `anthropic-version` is an optional string. `anthropic-beta` is an array of `AnthropicBeta` values and has to contain `webhooks-2026-10-07`; otherwise the request returns `404`. A request that sets both can look like this:

```
anthropic-version: 2026-10-21
anthropic-beta: webhooks-2026-10-07
```